Vessel programs at a shipyard take about eight years from first sketch to delivery, and the tooling lead wants the closing review to show how Claude was used from day one. The plan is to pull it all at the end.

That plan runs past what the Compliance API holds. Activity Feed records, the event metadata for the organization, are retained for 6 years. Local session transcripts, from sessions on users' machines, also default to 6 years, and a finite custom retention period or HIPAA readiness (30 days) changes that figure. The earliest years would be gone by delivery.

The approach is the one that applies to any legal-hold or audit horizon over 6 years: write each Activity Feed page and each local session transcript to the shipyard's own archive at the moment the pipeline ingests it, then build the review from that archive.